**The "Continue with Claude Code on the web" button**

"Continue with Claude Code on the web" is a button in the Claude Code desktop app that moves a local session to the cloud. After the move, a task started on desktop can be picked up from the web, or from a phone using the Claude mobile app. Anthropic announced the button on February 20, 2026, in a set of updates to Claude Code on desktop.